Before editing the tools of a live session in the Claude Managed Agents beta, a developer checks whether the agent has stopped working. If the session is still `running`, an interrupt must come ahead of the update. That step has a price with async tools, because a `running` session may merely be waiting for a call, and interrupting it ends the work in question. The status that `sessions.update()` requires for changes to the agent configuration is `idle`.